**Glossary: the names that appear in Python Message Batches code**

Claude's Message Batches API processes many Messages API requests as one asynchronous job. These are the identifiers a developer meets when calling it from the Anthropic Python SDK.

**`POST /v1/messages/batches`**: the REST endpoint of the Message Batches API.

**`client.messages.batches`**: the Python SDK's route to that endpoint, available on a client created with `anthropic.Anthropic()`.

**`Request`**: the type of one entry in the `requests` list. It is imported from `anthropic.types.messages.batch_create_params` and has two fields, `custom_id` and `params`.

**`custom_id`**: a label that the caller picks for one request. The same label comes back as `result.custom_id`, which ties an outcome to the request that produced it.

**`params`**: the Messages API parameters for one request, built with `MessageCreateParamsNonStreaming` from `anthropic.types.message_create_params`.

```python
Request(
    custom_id="request-2",
    params=MessageCreateParamsNonStreaming(
        model="claude-opus-5-6",
        max_tokens=16000,
        messages=[{"role": "user", "content": "Explain quantum computing basics"}]
    )
)
```

**Batch object**: the return value of `client.messages.batches.create(...)`. It describes the job and carries no model answers.

**`id`**: the batch object's identifier. Both `client.messages.batches.retrieve` and `client.messages.batches.results` take it as their argument.

**`processing_status`**: the batch object's field that says where the job currently stands.

**`result.result.type`**: the outcome of one request, read from an item yielded by `client.messages.batches.results(message_batch.id)`. Four values are possible: `"succeeded"`, `"errored"`, `"canceled"` and `"expired"`. Code on Python 3.10 or later can branch on them with `match/case`, while older interpreters need an `if/elif` chain.